A contractor has inherited a customer-support site whose Zoom chat assistant has started misbehaving, and she wants a short list of likely causes before she reads any code. Anthropic's knowledge-work-plugins repository on GitHub has one. Its Zoom plugin, found under `partner-built/zoom-plugin`, is a Claude plugin for planning, building and debugging Zoom integrations, and its virtual-agent skill includes a troubleshooting page titled "Common Drift and Breaks".

That page covers five Zoom Virtual Agent problems:

1. The SDK is not ready.
2. A campaign is configured but does not show.
3. Login fails because of a subdomain issue.
4. The script tag loads inconsistently.
5. Code still uses a deprecated URL command.

Each entry pairs a symptom, cause or check with what to do about it. She can find the file at `partner-built/zoom-plugin/skills/virtual-agent/troubleshooting/common-drift-and-breaks.md` and match her site's behavior against the five entries.